Which header value unlocks saved notes between chats? A developer at a ski-rental shop has been hunting for one, because the sample she copied calls `client.beta.messages.tool_runner` and uses a class whose name starts with `Beta`. She assumes the request will need a beta header too.

It does not. The memory tool, type `memory_20250818`, which lets Claude keep files across conversations, requires no beta header. What sits in each SDK's beta namespace is the convenience layer: the memory helpers and the tool runner that drives the request-and-result loop. The tool can be declared in an ordinary Messages call from the Python SDK:

```python
import anthropic

client = anthropic.Anthropic()

message = client.messages.create(
    model="claude-opus-5-6",
    max_tokens=2048,
    messages=[{"role": "user", "content": "Note that the Park family rents four pairs of skis each February."}],
    tools=[{"type": "memory_20250818", "name": "memory"}],
)
```

With the tool runner she works under `client.beta`; with the plain call her application handles the `tool_use` blocks itself.